**Q: One signal or several: which does the Common Room signals guide trust more?**

Several, provided they point the same way. The second interpretation principle in the guide, a reference file of the Common Room plugin's account-research skill, is written as "Signal clusters > single signals." A cluster here means multiple signals in the same direction, and the guide says such a group is much stronger than any individual signal. For instance, the guide links both rising active seats and adoption of new features to expansion. An account showing the two together would make a stronger case under this principle than an account showing just one of them.